Renee administers Linux servers and writes shell scripts daily. She wants the active model's name visible at the bottom of Claude Code, and she has started cutting the incoming session data apart with `grep` and `sed`.

What she is building is a status line script: Claude Code sends it JSON on stdin and displays what it prints. The example scripts for it come in three languages, Bash, Python and Node.js, so she can stay in Bash. The Bash versions capture all of stdin with `input=$(cat)` and leave the JSON parsing to `jq`:

```bash
#!/bin/bash
input=$(cat)
MODEL=$(echo "$input" | jq -r '.model.display_name')
echo "[$MODEL]"
```

With the JSON stored in `input`, Renee can pipe the same variable into `jq` once for every further field. A teammate who prefers Python or Node.js can start from the matching example in that language.